A backend engineer named Tobias wants his team's chat channel to get a message whenever someone alters a Claude workspace setting that matters, such as a cap on API keys. He does not want a ping each time a workspace gets a new color.

He can poll the Compliance API activity feed (`GET /v1/compliance/activities`) for `platform_workspace_updated` activities and branch on each entry of the `updates` array. An entry's `type` names the workspace field that changed, and it takes one of twelve values:

- `allowed_inference_geos`
- `default_inference_geo`
- `display_color`
- `external_key_config_id`
- `inference_data_retention`
- `max_api_key_age_hours`
- `max_api_keys`
- `max_members`
- `max_oauth_apps`
- `name`
- `tag_count`
- `unspecified`

Tobias skips `display_color`, forwards `max_api_keys`, and gives `unspecified` a fallback branch. His message can quote `previous_value` and `current_value` from the same entry.